`advanced-tool-use-2025-11-20` and `tool-search-tool-2025-10-19` are the two betas that Claude Desktop on third-party (3P) deployments uses for tool search, the feature that loads MCP tool definitions only when Claude needs them and that the `toolSearchEnabled` key controls. Claude sends `advanced-tool-use-2025-11-20` on Foundry and `tool-search-tool-2025-10-19` elsewhere. If the beta is refused with HTTP 400 or 422, Claude retries without tool search.